**I added one word to my prompt and Claude stopped using the cache. I figured near-matches would still count. Is that a bug?**

That is expected behavior. Prompt caching in the Claude API uses stored work on a follow-up request only if the content up to and including the cache breakpoint is identical. The breakpoint is the block you marked with `cache_control`. Even a small change in that stretch, such as adding the word "please", invalidates the cache and forces Claude to reprocess everything.

Content after the breakpoint is processed normally and isn't part of the cached work. If some wording varies from request to request, move it into a block that comes after the breakpoint and keep the earlier content unchanged.